**New admin here. I paused an agent on our self-hosted Claude Managed Agents server, and the status hasn't moved past `pausing`. How long do I give it, and how could it even get stuck?**

Give it a minute. If the session still shows `pausing` after that, stop its sandbox by hand. It can get stuck because compromised code is able to freeze the sandbox's worker and keep running, with the sandbox's network access still available to it. So a pause is no guarantee of a stop. Suspecting that a sandbox is compromised is also reason enough to stop it manually, whatever the status says. You'll need an administrator's credential and a terminal, set up the same way as for pausing an agent.